# Skills, Subagents and Hooks in Claude Code Compared

Anthropic rates skills, subagents and hooks as low in context cost, each for a different reason. Compaction, mentioned below, is what Claude Code does to the conversation during long sessions.

**Skills** are folders of instructions, scripts and resources in `.claude/skills/`. Each has a `SKILL.md` file with a name, description and body. A session begins with the name and description alone, and the body arrives when a slash command or a task match invokes the skill. Procedural workflows such as deploy or release checklists fit here. The built-in `/code-review` skill is one example: it examines the current diff and reports findings while leaving files unedited, and its playbook keeps the approach the same on each invocation. Invoked skills share one token budget for re-injection at compaction, so in a session with many skills the oldest drop first.

**Subagents** announce slightly more at session start: a name, a description and a tool list. The body loads only when the subagent is called through the Agent tool, and the work happens in a separate, isolated context window. The main session receives just the final message, a summary plus metadata. Anthropic points to parallel work and to side tasks such as deep search, log analysis and dependency audits.

**Hooks** are triggered by lifecycle events, and compaction does not affect them at all. Their configuration sits outside the main context, though output such as blocking errors may come back. They serve deterministic automation: running linters, posting to Slack on completion, blocking commands, or backing up chat history on PreCompact.